Field surveyors upload site reports through a tablet app, and its developer is sketching a small wrapper for storing those documents on Claude Platform. Before writing it, the developer wants to know how many calls the wrapper must cover.

The Claude Files API has five, all under `/v1/files`:

| Operation | Request |
| --- | --- |
| UploadFile | `POST /v1/files` |
| ListFiles | `GET /v1/files` |
| GetFile (metadata) | `GET /v1/files/{file_id}` |
| DownloadFile | `GET /v1/files/{file_id}/content` |
| DeleteFile | `DELETE /v1/files/{file_id}` |

Uploading and listing share the collection path and differ only in method: `POST` sends a report up, and `GET` shows what is stored. The Files API is out of beta and needs no `anthropic-beta` header. Each request still carries `anthropic-version` (for example `2026-10-21`) and an API key, in `x-api-key` or as `Authorization: Bearer <key>`.